**How many fractional-second digits should timestamps have in an Access Transparency log leaf? I was going to normalize everything to milliseconds.**

Don't normalize. Leaf strings in the beta transparency log, including `created_at`, `accessed_at`, and `reason_code`, are taken byte for byte from the event as the Activity Feed served it, so copying the original text is the simplest route. If you must re-derive a timestamp from another representation, reproduce the served rendering: RFC 3339 in UTC with a `Z` suffix. The digit rules differ by field:

| Field | Fractional digits |
| --- | --- |
| `created_at` | none when microseconds are zero, otherwise exactly six |
| `accessed_at` | zero, three, six, or nine, the shortest that preserves its nanoseconds exactly |

Half a second therefore ends in `.500000Z` for `created_at` and `.500Z` for `accessed_at`.